A game developer's promotional page has a moving grid, drifting particles and a glowing gradient all stacked behind the text. It looks crowded, and she is concerned about how smoothly it runs. She wants to tell Claude how to redo it.

The closing lines of the `<use_creative_backgrounds>` block in `FRONTEND_AESTHETICS_GUIDE.md`, a prompt guide in Anthropic's archived repository `anthropics/riv2025-long-horizon-coding-agent-demo`, cover both concerns:

```
Prioritize CSS-only implementations using transform/opacity for performance. One sophisticated background creates more impact than multiple competing elements.
```

The first sentence concerns how the background is built: CSS alone is the priority, using transform and opacity, and performance is the stated reason. The second is the guide's design opinion that a single sophisticated background has more impact than several elements competing with each other. Following it, she would keep one effect, such as the animated grid, and drop the other two.